Console users complete the Amazon Bedrock opt-in to zero data retention (ZDR) for their customers with two clicks, but only after two events: ineligible traffic has been fully moved out of the AWS account, and Anthropic has approved that account. Sign in to the same account that requested access and reopen the **Trusted access programs** page. After approval, the card there offers the button you need, and you press it once to start and once more to confirm. Its label both times is **Opt in**.